**Q: I assumed Amazon Bedrock has its own rules about which Claude models can read each other's thinking blocks. And what happens once three models have touched one conversation?**

Model switches under preserved thinking work the same way on every platform, so the compatibility between two models on Amazon Bedrock matches the Claude API. Preserved thinking determines which thinking blocks from earlier turns a model can use.

After several switches, check each model in the history separately against the model you are moving to. Suppose the history holds blocks from Claude Fable 5.1 and Claude Haiku 5.5, and the next request goes to Claude Opus 5.5. Opus 5.5 reads the Haiku 5.5 blocks and can't read the Fable 5.1 blocks, which the API drops without an error. Moving to another account or platform is a separate matter, because some models' blocks are tied to an account.